When a Linux application handles raw video, share or audio data through the Zoom Video SDK, it chooses a memory mode for each of the three kinds before initializing the SDK. The rule in the Zoom plugin's `video-sdk/linux` skill (from anthropics/knowledge-work-plugins) is the same for all three: always heap mode, whose constant is `ZoomVideoSDKRawDataMemoryModeHeap`.

```cpp
ZoomVideoSDKInitParams init_params;
init_params.videoRawDataMemoryMode = ZoomVideoSDKRawDataMemoryModeHeap;
init_params.shareRawDataMemoryMode = ZoomVideoSDKRawDataMemoryModeHeap;
init_params.audioRawDataMemoryMode = ZoomVideoSDKRawDataMemoryModeHeap;
```